**`.claude/agents/*.md` and `agents=`: two ways to define subagents**

Files matching `.claude/agents/*.md` define subagents on the filesystem, and they are the path used for interactive Claude Code CLI workflows. The `agents=` parameter of `ClaudeAgentOptions` defines subagents programmatically in the Claude Agent SDK for Python, taking a dictionary that maps names to `AgentDefinition` objects. When an SDK application ships as code, `agents=` is the natural fit, since it carries no filesystem dependency. An example value, given two `AgentDefinition` instances, is `agents={"approver": approver, "escalator": escalator}`.